A system card exists for Claude Opus 4.8, the legacy Opus model released May 28, 2026, and it can be opened at https://www.anthropic.com/claude-opus-4-8-system-card. It records the safety evaluations of the model along with the deployment decisions made for it. The address is on the anthropic.com domain, whereas Claude Platform reference pages such as Pricing sit under platform.claude.com.